**Step 3 of a prompt eval: feed through Claude**

"Feed through Claude" is the third step of a typical prompt evaluation (eval) workflow. Each record in the evaluation dataset, the set of sample inputs, is merged with the prompt template to create a complete prompt. Every complete prompt is sent to Claude, and the responses are collected. Repeating this for all questions in the dataset builds a collection of question-answer pairs, such as the question "What's 2+2?" paired with an answer like "2 + 2 = 4".